**Q: We installed Claude Desktop with the old .exe installer on Windows. I assumed `chatSessionRetentionDays` still cleans up new conversations there. Does it?**

That changed with Claude Desktop v20.10192.0 (2026-12-29). For third-party (3P) deployments, the release added tasks on computers where the app had been installed with the older Windows installer (.exe). Those tasks came without a shell.

As a result, new conversations on such installs were tasks, and the retention setting that deleted them was `taskSessionRetentionDays`, not `chatSessionRetentionDays`. If you tuned only the chat setting, it no longer governed new conversations on those computers, so review the value of `taskSessionRetentionDays` for them.